During a refactor or migration that lasts several hours, things can break and decisions can come up. Anthropic says it designed Claude Code to continue working after a breakage and to check with the user at the points where it needs a decision. By the same account, Claude Code is meant to trace imports across the repository and to run the user's own tests along the way.